# Decision guide: picking a Zoom OAuth flow

The Zoom plugin's `zoom-oauth` skill, published in the GitHub repository anthropics/knowledge-work-plugins, answers "Which Flow Should I Use?" with a decision tree. Written out as questions, it works as follows.

**First question: what are you building?**

- Backend automation on your own account leads to the Account flow, also called Server-to-Server (S2S) OAuth.
- A chatbot only, for Team Chat, leads to the Client flow. Client Authorization uses a General app and the grant type `client_credentials`, which the skill describes as a chatbot-scoped Client Credentials Grant.
- An app for other users or accounts cannot be settled yet and moves on to the second question.

**Second question: does the device have a browser?**

- If it does not, choose the Device Flow. The skill's examples are a smart TV and a Meeting SDK device. Device Authorization runs on a General app, corresponds to the Device Authorization Grant of RFC 8628, and uses this grant type:

```
urn:ietf:params:oauth:grant-type:device_code
```

- If it does, choose the User flow, which is the authorization code flow.

**A last check for the User flow: can the app keep secrets?**

The tree adds PKCE (Proof Key for Code Exchange) to the User flow when the app is a public client. In the skill's terminology, a public client is one that cannot keep secrets, such as a mobile app or an SPA, and it should use PKCE. A confidential client, such as a backend server, is able to keep secrets.

The browser question arises only on the branch for other users or accounts. Backend automation and chatbot-only apps are decided by the first answer.